**One product, two stages: when Offline access starts to matter**

Consider a report-writing product that uses Linked billing, a Claude Platform beta in which each customer's Claude organization pays for that customer's usage. Its needs change as it grows.

**Stage one: all calls come from the company's own back end.** The back end calls the Claude API as the operator service account, the only account permitted to bill linked customers. It uses that account's credential and names the user profile of the customer being billed. Nothing else bills, so the team leaves **Offline access** off on the OAuth app's **Permissions** tab.

**Stage two: an agent in a sandbox calls Claude for customers.** This is code that the company doesn't fully control, which is a case for the second billing path: the customer's own OAuth access token. Such a token counts as the operator account but can bill that single customer and no other. A team that simply wanted every billed request to use the customer's token would choose the same path.

Access tokens expire within 1 hour. Getting new ones without returning to the customer takes a refresh token, so the team now turns **Offline access** on.

**The cost of switching late.** Customers who linked during stage one never gave the app a refresh token. Each of them has to go through approval again, and the team does not unlink them beforehand. Had **Offline access** been turned on before anyone linked, this second round of approvals could have been avoided.